**Shared fields on workspace compliance activities**

`actor` and `workspace_id` appear on every workspace External Storage, data retention, member and rate limit activity that the Claude Compliance API returns from `GET /v1/compliance/activities`. `workspace_id` is a string, and `actor` takes one of several shapes, including `APIActor`, `UserActor` and `UnauthenticatedUserActor`. These objects also share five optional fields: `type`, `id`, `created_at`, `organization_id` and `organization_uuid`. The two organization fields can be null.